An operations director at a freight company wants her own staff to take an AI agent from a whiteboard sketch to daily use, and she is looking for guidance from people who have done this with real customers. Anthropic's article "How Anthropic's engineers turn ideas into AI agents," written by Abby Sticha and dated December 7, 2026, addresses that need. It belongs to Notes from the Field, a series in which Anthropic forward deployed engineers and technical deployment leads share best practices from real customer deployments. The article lays out the process that Anthropic's forward deployed engineering (FDE) team runs with customers to take a single agent from an idea to production. Its stated goal is to enable enterprises to run the same process with their own technical and business teams, which is what the director plans to do.